A finance controller learns that the marketing team wants an AI to edit ad campaigns and asks what stops it from spending money nobody agreed to. Supermetrics planned the guardrails for its Claude connector at the design stage instead of adding them after testing. Co-CEO Mikael Thuneberg stated the principle: "The system should never take an action that could surprise the user." In practice, new campaigns are created paused rather than live, so nothing reaches the market until a person actively chooses it. Customers can set approval levels for each account. An approval page then lists each change so that stakeholders can approve or reject it.